A platform engineer preparing a proposal for her manager wants a first-hand account of a company letting an AI agent take the first look at broken builds, written by someone who built such a system. Anthropic published one on August 18, 2026: "Claude on call: How Claude Tag serves as Anthropic's first responder for CI/CD failures." The author, Sachin Malhotra, is an engineer on Anthropic's Continuous Integration (CI) team, and he walks through the on-call agent he built that powers CI incident response at the company. The agent's backbone is Claude Tag, which an organization owner adds to a Slack channel. Malhotra first gives an overview of the setup and then goes through the stages of an incident, including detection, triage and resolution. His stated aim is that readers can build it themselves.